**The fixed overhead of programmatic tool calling**

Programmatic tool calling on the Claude API has Claude invoke tools from code (code execution `code_execution_20260120` or later), and it comes with a small fixed overhead made of container startup and script generation. In return it offers large savings on tool-result tokens and model round trips. The overhead can exceed those savings when there are only a few tool calls with small responses, especially on the first turn of a conversation.